The `inline-tools-2026-09-15` beta header, one of two that enable Claude's mid-conversation tool changes (offering or withdrawing tools between turns), is supported on four platforms: the Claude API, Claude Platform on AWS, Claude Models on Google Cloud (Anthropic managed) and Microsoft Foundry. The other header, `mid-conversation-tool-changes-2026-07-01`, is supported on those same four and on two more, Amazon Bedrock and Claude Models on Google Cloud (Google managed).